**One primary endpoint, with exceptions**

Many medical device trials carry primary endpoints for both safety and effectiveness, which shows that adding a primary endpoint does not always force an adjustment to the sample size calculations and p-value threshold, though it may. The general advice is still a single primary endpoint that measures the primary objective in a clinically relevant, valid and reliable way. Both the advice and the device example come from `FDA-Clinical-Protocol-Template.md`, the NIH/FDA template bundled with the clinical-trial-protocol skill in the anthropics/healthcare GitHub repository.